# Troubleshooting: a Claude tool-use script finishes with half the job done

**Symptom.** A Python script calls the Claude API with `claude-opus-5-6` and asks for two separate meetings. The first meeting is created, the second is not, and no closing answer confirms both.

**Cause.** The script makes one request, runs one tool, sends one follow-up and then treats the task as complete. The follow-up response may still have `stop_reason` set to `"tool_use"`, which means Claude is waiting for another tool result. Tasks commonly unfold this way: create an event, read the confirmation, create the next one.

**Fix.** Replace the fixed two-request sequence with a `while` loop that runs tools and returns results until `stop_reason` changes. Below, `tools` holds the tool definitions, `messages` starts with the user's request, and `run_tool` is your function that executes a tool by name.

```python
args = dict(
    model="claude-opus-5-6",
    max_tokens=1024,
    tools=tools,
    tool_choice={"type": "auto", "disable_parallel_tool_use": True},
)

response = client.messages.create(**args, messages=messages)

while response.stop_reason == "tool_use":
    tool_use = next(block for block in response.content if block.type == "tool_use")
    result = run_tool(tool_use.name, tool_use.input)
    messages.append({"role": "assistant", "content": response.content})
    messages.append({"role": "user", "content": [{
        "type": "tool_result",
        "tool_use_id": tool_use.id,
        "content": json.dumps(result),
    }]})
    response = client.messages.create(**args, messages=messages)

final_text = next(block for block in response.content if block.type == "text")
print(final_text.text)
```

Both calls to `client.messages.create` use identical arguments, including `tool_choice`. This version reads one `tool_use` block, Claude's tool request, from each response.

**Check.** The natural-language answer is read only after the loop exits, by scanning the last response for its text block and printing `.text`. Hard-coding two iterations is not a fix, because the number of passes depends on how Claude breaks the task down and may be one or several.